A trucking company's claims counsel handles crash suits in several states and asks how much it matters that the injured driver was partly careless. The claim-chart skill's element templates, in the litigation-legal plugin of Anthropic's claude-for-legal repository, treat comparative fault / contributory negligence as jurisdiction-dependent. The baseline elements are the plaintiff's own negligent conduct, proximate cause of the plaintiff's own injury, and, in comparative regimes, apportionment of fault. According to the template's caveat, the jurisdiction's regime determines the effect. The regimes are pure comparative, modified comparative with a 50% or 51% bar, and pure contributory negligence, which is a complete bar in Alabama, Maryland, North Carolina, Virginia and D.C. Counsel therefore identifies each case's regime and confirms the elements against the controlling pattern jury instruction or statute before mapping evidence.